Giving Claude a specialized capability for one particular task can be done by bundling three things together: instructions, executable code and resources. When such a bundle is organized so that Claude can discover it and load it dynamically, Anthropic's Claude Skills Cookbook calls it a Skill. The cookbook, found in the anthropics/claude-cookbooks repository on GitHub, also offers the informal label "expertise packages" for these bundles.